The Zero Trust for AI agents guide from Anthropic rejects the idea that fast attackers should be met by taking humans out of the loop. Its position is that humans should be moved "off the bookkeeping and onto the decisions." Four tasks are to be automated: evidence collection, enrichment, correlation and documentation. Three kinds of call stay with people: containment, disclosure and customer communications. The guide also holds that evidence collection and write-ups should never limit how fast humans can decide during an incident.